A grader, within the outcome loop of Claude Managed Agents (beta), compares the artifact that the agent produced with the rubric, the markdown list of scoring criteria for the target result. It then returns an explanation of one of two kinds: a summary of which criteria passed and which failed, or a confirmation that the artifact satisfies the rubric. The agent is handed this explanation as feedback for its next iteration.